**Channel memory in Claude Tag**

Channel memory is the Claude Tag layer that holds facts Claude saves while working in a Slack channel. Anyone in the channel can shape it simply by telling Claude, for example "remember for this channel: post reports as a table." No admin is involved. Memory ranks below custom instructions, the standing guidance Claude reads in every session at a channel, workspace or organization scope.